**I'd like every statement my research subagent returns to be traceable. Is there wording that covers this for both web pages and local files?**

Ask for a source URL or a file path on every claim. For a low-cost worker in a Claude Managed Agents multiagent session (beta), these two Python arguments to `client.beta.agents.create` do it:

```python
description="Fast, low-cost, read-only researcher. Give it one well-scoped question; it searches, reads, and reports findings with sources.",
system="Answer exactly the question you are given. Search and read as much as you need, then report concise findings with a source URL or file path for every claim.",
```

The `system` prompt limits the worker to the assigned question and asks for concise, cited findings. The `description` states what to give it: one well-scoped question. Only the subagent's report returns to the lead agent, so those citations give the lead something to verify.